`session.status` in Claude Managed Agents (beta) aggregates the statuses of the session's threads. A thread is the context-isolated event stream in which one agent, either the coordinator or a subagent it delegates to, does its work. If any thread has the status `running`, then `session.status` is `running` as well. The field therefore describes the whole multiagent session and not the coordinator alone.